**Two engineers classify an organization for Enterprise Frontier Safeguards**

Priya and Tom are getting access to Enterprise Frontier Safeguards (EFS), in beta on Claude Platform. The Verification Portal (portal.anthropic.com) has asked, ahead of the terms, how their organization is used and whether it processes protected health information (PHI).

**Tom:** We mostly use Claude for coding help. That's **Internal use**, right?

**Priya:** It would be if only our team used Claude. The same organization also powers the recipe summaries on our public site.

**Tom:** Those are free, and visitors can't type a prompt.

**Priya:** Neither detail matters. **Customer use** covers any product or service that people outside the business use, free or not, promptable or not. An organization with both uses picks **Customer use**.

**Tom:** Then what happens to the coding traffic?

**Priya:** The portal can create a separate **Internal use** organization for us, or link one, and we move the coding traffic into it. Either way the two organizations end up linked, and that link is permanent.

**Tom:** Can I select it now and see what happens?

**Priya:** Not as an experiment. The answer can take effect immediately. Switching to **Customer use** ends access that's only for internal use and can block some requests. Going back to **Internal use** isn't self-service, and neither is removing a record that an organization doesn't process PHI. Both go through Anthropic support.

**Tom:** And if we had answered **Internal use** and needed to switch later?

**Priya:** Support handles some of those switches too, such as when the company has already accepted the terms, or when the organization has Cyber Verification Program access or any form of zero data retention.